**`the engine reported:` block**

`the engine reported:` heads a block in the output of a failed Claude Code mod test, and errors about stubs (hooks that answer in Claude Code's place) appear under it. Two messages point to a wrong or missing stub:

- `returned neither { value } nor { deny }`: a stub for a mods API call handed back a bare value, and this fails the test.
- `no implementation for` plus a name: the mod made the named call, but no stub answers it.